**Required video events in the Zoom Video SDK for Web**

`peer-video-state-change`, `user-added`, `user-removed` and `user-updated` are the four events that an app must subscribe to in order to render participant videos properly. That requirement comes from the Video SDK Web reference in the partner-built Zoom plugin, kept in the anthropics/knowledge-work-plugins repository on GitHub. Each one is registered through `client.on(...)`, where `client` is the object created by `ZoomVideo.createClient()`.

```javascript
client.on('peer-video-state-change', async (payload) => { /* ... */ });
client.on('user-added', (payload) => { /* ... */ });
client.on('user-removed', (payload) => { /* ... */ });
client.on('user-updated', (payload) => { /* ... */ });
```